# Refactoring note: switching a Python vision call to inline base64 data

A plant-identification script called Claude's Messages API with a `url` image source. The maintainers now want the script to fetch each image itself and send the bytes inline. This note records the change.

**Encoding.** Base64 turns binary image data into text that fits in a request. One line downloads, encodes and decodes the result to a string.

**Block shape.** The `source` object changes its `type` to `base64` and gains `media_type` and `data`. The surrounding structure stays the same: the user message's `content` is a list with an image block and a text block, ordered image first as in Anthropic's vision example.

```python
import base64
import anthropic
import httpx2

image_url = "https://platform.claude.com/docs/images/vision-example.jpg"
image_media_type = "image/jpeg"
image_data = base64.standard_b64encode(httpx2.get(image_url).content).decode("utf-8")

message = anthropic.Anthropic().messages.create(
    model="claude-opus-5-6",
    max_tokens=1024,
    messages=[
        {
            "role": "user",
            "content": [
                {
                    "type": "image",
                    "source": {
                        "type": "base64",
                        "media_type": image_media_type,
                        "data": image_data,
                    },
                },
                {"type": "text", "text": "What is in the above image?"},
            ],
        }
    ],
)
print(message)
```

**Media type.** The sample file is a JPEG, so the value is `image/jpeg`. The other supported values are `image/png`, `image/gif` and `image/webp`. If the script starts handling those formats, `image_media_type` can no longer be a constant.

**Cleanup.** Delete the old `url` request when the new one goes in. The two source types are alternatives for delivering one picture, and application code should send only one of them. Leaving both in place would make two separate requests about the same image.